According to the legal-response skill in Anthropic's Legal Productivity Plugin, a template for responding to a subpoena or other legal process has five key elements: the case reference and jurisdiction, specific objections (if any), a preservation confirmation, a timeline for compliance, and a privilege log reference (if applicable). The skill also cautions that such templates are starting frameworks, since subpoena responses almost always require individualized counsel review.